Raj, who runs a landscaping business, lost a large contract without ever being told no. Nobody had decided who would call next or when, and the conversation faded out.

The crm-autopilot skill in Anthropic's small-business plugin keeps a next-step queue for this problem. Its principle is that every open deal needs three things: an owner, a next action and a date. Deals missing any of them are the ones that quietly die. The skill says that surfacing them is most of the value in a run of standing mode, its scheduled CRM sweep.

Claude refreshes the queue on each run and lists the gaps briefly, as in the skill's example:

```
No next step set — these are the ones that go quiet:
  Fairmount Commercial   USD 9,400   last activity Jul 11
  Delta Park             USD 22,000  last activity Jul 19
```

The skill notes that an owner can fix both lines in a minute.